An older Claude model still powers the hint engine of a math-puzzle app. Wanting tidy numbers, its maintainer sets the reasoning allowance and the overall response limit to the same value, 4000, and every call starts failing.

The two settings are `budget_tokens`, the thinking budget, and `max_tokens`, the request's required token limit. On older Claude models that still accept `budget_tokens`, the Claude API returns a 400 when `budget_tokens` is equal to or greater than `max_tokens`. Equal values count as a violation. The maintainer either lowers `budget_tokens` below 4000 or raises `max_tokens` above it.

This rule matters only where the parameter is accepted. Claude Opus 4.7, Opus 4.8, Claude Opus 5, 5.5 and 5.6, Claude Sonnet 5.6 and Fable 5, 5.1 and 5.2 reject `budget_tokens` with a 400 at any value and use `thinking: {type: "adaptive"}` in its place.